Walking through every version of an eligibility list can take several requests when the versions don't fit in one response. The first request carries no cursor. Each response then supplies either a cursor string for the following page or `null` once the results are exhausted. In the Claude API's List Eligibility Lists endpoint (`GET /v1/user_profiles/eligibility_lists`, in beta and limited to platforms Anthropic has approved), the response field holding that cursor is `next_page`, and it is sent back in the optional `page` query parameter.